During a board discussion at a physician group, a medical director is asked why their records vendor picked the AI company it did, and whether the choice rested on performance alone. The vendor is Elation Health, and its CEO and Co-Founder, Kyna Fong, answered this in Anthropic's customer story: "We chose Claude by Anthropic for the strength of its model and its reputation for responsible AI." She continued, "That balance of performance plus trust was a decisive factor." By her account, then, two considerations counted together: how strong the model was and how Anthropic was regarded on responsible AI. The director can add that Elation's Clinical Insights feature, which produces cited summaries of patient charts in its primary care electronic health record, is powered exclusively by Claude Haiku 4.5.